Writing `disabled = {}` inside `subagents`, `workflows`, or `advisor` switches that setting off in the Anthropic Terraform provider. These three are the settings of the `multiagent_20261001` type, in the `multiagent` argument of the beta Claude Managed Agents resource `anthropic_beta_agent`.

```hcl
multiagent = {
  multiagent_20261001 = {
    workflows = { disabled = {} }
  }
}
```

Omission has a different effect. If one of the settings is dropped from the configuration, the agent holds on to its current value.